A managing director inherits a peer comparison spreadsheet from an analyst who has left, and she cannot work out what it is trying to show. She asks what approach would make the next one understandable.

The comps-analysis skill in Anthropic's anthropics/financial-services repository, which teaches Claude to build comparable company analyses ("comps"), states its philosophy in one line: "Build the right structure first, then let the data tell the story." It lays out an order of work. Start with headers that force strategic thinking about what matters, input clean data, build transparent formulas, and let statistics emerge automatically. The skill also gives a test that matches the director's complaint: a good comp should be immediately readable by someone who didn't build it.